**Q: How many tools can I actually hook up to the Claude Compliance API? Is it just a handful of partners?**

It is well beyond a handful. Anthropic announced in its Claude changelog, under the title "Over 100 Claude Compliance API integrations," that IT and security teams can now send Claude data to over 100 security and compliance tools. The Claude Compliance API is the interface through which that data reaches a connected tool, and Anthropic describes the integrations as covering tools that teams already use. The announcement applies to two kinds of account, Claude Enterprise and the Claude Platform, which the changelog labels Enterprise and API.